**Windmill HR: a performance review connector for Claude**

Windmill HR is an entry in the Claude marketplace, published at claude.com/marketplace/plugins/windmill-hr. It links Claude to Windmill so that a user can draft performance reviews, manage 1:1s (one-on-one meetings), send pulses and collect feedback while staying inside Claude.

The listing describes Windmill as an AI-powered performance review platform built for People Ops teams. It presents the connector as a way of bringing the whole review workflow into Claude, and sums up the change in one line: "Instead of clicking through dashboards, just ask." Requests are made in ordinary language.

Pulse surveys, or pulses, show how far such requests reach. Through the connector a user can create a pulse and schedule it, or send it instantly. After it has gone out, the user can nudge the people who have not responded and analyze the results. One of the listing's suggested prompts is "Send the engagement pulse to the engineering team now".

People data is covered as well. Employee records can be queried and updated, groups can be managed, and members can be invited to the workspace.

One condition applies to all of these actions. The listing states that all access respects the user's Windmill role and permissions, so working through Claude is governed by the same role and permissions that the person holds in Windmill, whether the request reads data, changes an employee record or sends a survey.